**Q: Do I need to paste my tool schemas into my own system prompt so Claude knows about them? And does passing `tools` throw my system prompt away?**

Neither is the case. When a Claude API request includes the `tools` parameter, the API builds a special system prompt from your tool definitions, the tool configuration and any system prompt you supplied. Its parts come in this order:

1. An introduction stating that a set of tools is available
2. Formatting instructions
3. The tool definitions in JSON Schema
4. Your system prompt
5. The tool configuration

Your text is kept and sits after the definitions. The schemas are already in the constructed prompt, which is designed to instruct the model to use the tools and to supply the context they need.